Home is a page that some organizations have in Claude's Organization settings. In the new menu for Team and Enterprise plans, it does not belong to any of the five sections (Organization, Spend, People, Products, and Library). The menu lists Home above them instead. This placement is relevant only to organizations that have a Home page.